**Q: PHP, Claude on Amazon Bedrock. Which class do I instantiate?**

Use `Anthropic\Bedrock\MantleClient` when you want `bedrock-mantle`, the Amazon Bedrock endpoint that exposes Claude through the Messages API. Install the packages with `composer require anthropic-ai/sdk aws/aws-sdk-php`, give the constructor an `awsRegion`, and call `messages->create` with named arguments:

```php
use Anthropic\Bedrock\MantleClient;

$client = new MantleClient(awsRegion: 'us-east-1');

$message = $client->messages->create(
    model: 'anthropic.claude-opus-5-5',
    maxTokens: 1024,
    messages: [
        ['role' => 'user', 'content' => 'Hello, Claude'],
    ],
);

echo array_find($message->content, fn ($block) => $block->type === 'text')->text;
```

In the PHP SDK the token limit is spelled `maxTokens`, in camel case. The model string is the Bedrock ID for Claude Opus 5.5, and the final line prints the first text block of the reply.